`externally-managed-environment` appears in the terminal of a data analyst who is setting up a Python script to group customer survey comments by theme. He uses Homebrew Python on macOS, and his company reaches Claude through its AWS account.

The Python SDK for Claude Platform on AWS is the `anthropic` package with the `aws` extra. On macOS with Homebrew Python, and in other externally managed Python environments, `pip install` can fail with this PEP 668 error. Creating and activating a virtual environment first avoids it:

```bash
python3 -m venv .venv && source .venv/bin/activate
pip install -U "anthropic[aws]"
```

After installation, the script imports `AnthropicAWS` with `from anthropic import AnthropicAWS`. This client, which is in beta, handles SigV4 request signing for AWS, builds the base URL from the region, and adds the `anthropic-workspace-id` header.